**The Claude Desktop log and consent decisions**

The desktop log in Claude Desktop records two things about consent for bootstrap-delivered settings. It names the keys that are awaiting user consent, and it records the user's decision. Those keys come from a bootstrap server, the organization-hosted endpoint that returns configuration as JSON, and they are the ones that point at local commands or credential files, change where a user signs in, or change where requests are sent.